**Team Chat API and Chatbot API: two starting checklists compared**

Zoom Team Chat has two integration types, and the `build-zoom-team-chat-app` skill in the partner-built Zoom plugin (Anthropic's knowledge-work-plugins repository) warns that they are not interchangeable. The Team Chat API sends messages as a real authenticated user. The Chatbot API sends them as a bot. Each has its own getting-started checklist in the skill.

| | Team Chat API (user type) | Chatbot API (bot type) |
|---|---|---|
| First step | Read the API Selection Guide | Read the API Selection Guide |
| Second step | Complete Environment Setup | Complete Environment Setup |
| Credentials | Client ID, Client Secret | Client ID, Client Secret, Bot JID, Secret Token, Account ID |
| Configuration | Add required scopes | Enable Team Chat in Features; configure the Bot Endpoint URL and Slash Command |
| Local testing | No step listed | Set up ngrok |
| Implementation | OAuth flow | Webhook handler |
| Finish | Send first message | Send first chatbot message |

The two lists open identically and then diverge. The user-level list has six items and the bot list has eight. A bot needs five credentials against two, the extra three being the Bot JID, Secret Token and Account ID.

Both opening steps match material from the skill's first release. Version 1.0, dated 2026-02-09, was the initial documentation, and its core concepts were API selection, environment setup and webhooks. It also shipped a complete chatbot setup example, a message cards reference and common-issues troubleshooting.